A head of engineering notices that her managers approve AI tooling plans without knowing why developers still move slowly. She wants one exercise that would give them firsthand knowledge.

Andy Fang, co-founder and CTO of DoorDash, described his version in Anthropic's Office Hours interview with Claude Code creator Boris Cherny. He set a goal for every DoorDash engineering manager to try to ship production code. A prototype did not count, he said, because one is pretty easy to ship on a local setup. Managers were to "go through all the hoops at DoorDash to get something merged in production" and do it themselves.

Fang said the exercise opens managers' eyes in two ways. They see the capabilities of the models, and they see what is blocking the engineers on their team or keeping them from moving as fast as they ideally could.